The internal help contact of a Claude Team or Enterprise organization is not displayed to the Primary Owner on their own account page. Other members see it in Settings > Account as the person or team to ask about access, seats, and managed features. A Primary Owner who wants to confirm how the contact looks should ask another member to check.